**Once a day, for anyone with Analytics dashboard access**

Once a day is the refresh rate for Anthropic's beta report on how often Claude runs the skills attached in Slack channels. The condition for opening the report is being able to view the organization's Analytics dashboard, and anyone who meets that condition can see it. Anthropic stated both points in its October 26, 2026 changelog entry for the Skills view in Claude Tag analytics.